Transcripts are the readable form of a workspace's Claude traffic under Enterprise Frontier Safeguards (EFS, in beta). Each Transcript is a copy of a prompt and response meant for your team to read. The other form, Sealed Safety Data, covers prompts, responses, and model reasoning, and it is encrypted in Anthropic's format. Your team can't read Sealed Safety Data, and keeping it in a bucket that you own doesn't change that.